Before deploying a research agent as a service, a platform engineer at a brokerage wants to read how it is defined, which helpers it hands work to and what notes come with it.

In the anthropics/financial-services repository, `managed-agent-cookbooks/` has one directory per named agent, holding its Claude Managed Agent template:

```
managed-agent-cookbooks/<slug>/
├── agent.yaml
├── subagents/*.yaml
├── steering-examples.json
└── README.md
```

`agent.yaml` defines the agent, and its system prompt and skills point to `../../plugins/agent-plugins/<slug>/...`, so the deployed agent and the Claude Cowork plugin draw on one source. She follows that path to read the prompt itself. The `subagents/*.yaml` files define depth-1 leaf workers, the helpers one level below the main agent. `steering-examples.json` sits beside them, and the `README.md` gives the agent's security tier and handoff notes.